A Zoom webhook endpoint passes validation when it is reachable over HTTPS, each event appears once, and responses are consistently 2xx. To check this, run `curl -sS -i "https://your-domain.example/webhook"` against the actual webhook route, and `curl -sS -i "https://your-domain.example/health"` if a health route exists. While sending test events, watch the logs with `pm2 logs your-service --lines 100`, or the docker or systemd equivalent. These commands come from the Webhooks 5-Minute Preflight Runbook of the partner-built Zoom plugin in Anthropic's knowledge-work-plugins repository.